Priya, an account manager, has a tool connected to her own claude.ai account and wants Claude in Slack to use it when she asks for help with her work. She had assumed an administrator would need to set that up.

Claude Tag, which is Claude working in a team's Slack on Team and Enterprise plans, handles this through personal connectors. A connector is a tool on one person's claude.ai account, and each user manages their own connectors there. Priya's connectors determine which of her tools apply in her one-to-one direct messages with Claude Tag.

In a Slack channel or group DM, Claude Tag can offer to use her connectors for a task she asked for, and it does so only after she allows it. It never uses them for anyone else's request, and they don't do the channel's shared work.